To trace everything belonging to one group of related tools in Anthropic's agent-sdk-workshop, a developer looks at three pieces of Python code. The `@tool`-decorated functions come first, the Agent SDK's `create_sdk_mcp_server()` call that bundles them follows in the same block, and the group's entry sits in the `TOOL_CATALOG` dict at the end of the file. Such a group is called a tool category, and the file laid out this way is `tool_library.py`.

```python
knowledge_server = create_sdk_mcp_server(
    name="knowledge", version="1.0.0",
    tools=[search_knowledge_base, read_document],
)
```